Oren runs one Claude Code session on his frontend and another on his API. He has been copying notes between the two terminals and wants to know who the frontend session could message directly.

The `ListAgents` tool answers that question. It lists the agents and sessions Claude can message with the `SendMessage` tool, and it backs the `/list-agents` command, so Oren can type `/list-agents` to see the list. There is a condition: `ListAgents` appears only in sessions where cross-session messaging is enabled. If the tool is missing from his frontend session, that is the first thing to check. With cross-session messaging enabled and the API session shown in the list, Claude can use `SendMessage` to pass it the notes that Oren had been pasting by hand.